`claude plugin install` became the required step for certain plugins after Claude Code 2.1.349, released December 16, 2026. That version changed startup so that it stopped downloading a plugin listed in your own `enabledPlugins` in two cases. One was when only the project declared the plugin's marketplace, the catalog it comes from. The other was when the project set custom environment variables.

```bash
claude plugin install
```